An HVAC supply owner has two questions about an air filter: when it will run out, and how many to reorder. The filter sold 5.8 a day over the last 7 days and 4.1 a day over the last 28. The inventory-planner skill in Anthropic's small-business plugin answers the two questions with two different rates, which it says must not be mixed up.

`stockout_velocity` is the higher of the 7-day and 28-day rates. It is used for days of cover (how long the stock will last) and for the stockout date. For this filter it is 5.8.

`sizing_velocity` is the 28-day rate, and it is used for the reorder quantity. For this filter it is 4.1.

Had the 28-day rate been the higher one, both velocities would have been that same number.